A team that wants to run Claude Managed Agents on its own servers, for example to use beta workload authorization grants that get an OAuth access token for each agent, needs access to the self-hosted offering. The people to ask are your Anthropic account team, who take requests for access to self-hosted Claude Managed Agents.